On the last afternoon before a campaign goes out, Lucía, an editor at an education publisher, has a finished proposal and a newly written style rulebook on her desk. She wants both checked for gaps and contradictions before anyone calls them final.

The `quality-assurance` agent in the Brand Voice plugin, listed in the Claude marketplace, validates content and brand guidelines against brand standards. Since it covers both content and guidelines, the proposal and the rulebook each fall within its scope. Its description says to use the agent before finalizing output, to check four things: compliance, consistency, completeness and open question coverage. It is one of five agents in Brand Voice, alongside `content-generation`, `conversation-analysis`, `discover-brand` and `document-analysis`.